When the same code keeps being rewritten, or when a task needs deterministic reliability, Anthropic's plugin-dev toolkit recommends saving that code inside the skill as an executable file in Python, Bash or a similar language. PDF rotation is the illustrative case, handled by a file called `scripts/rotate_pdf.py`. The place for such code in a Claude Code plugin skill is the optional `scripts/` directory, as described in plugin-dev's skill-development skill.